A platform administrator at a biotech lab reaches Claude through Google Cloud (Anthropic managed) and uses `gcloud` credentials. She wants to see whether the lab's trace export target is enabled and when it last received data, and she is unsure which address to call.

Retrieve a Telemetry Destination reads one OpenTelemetry destination's configuration, state and most recent delivery results. On Google Cloud (Anthropic managed), the request goes to `claude.googleapis.com`, with the project and the `global` location in the path:

```bash
curl https://claude.googleapis.com/v1/projects/$ANTHROPIC_GOOGLE_CLOUD_PROJECT/locations/global/claudeOrganization/invoke/v1/organizations/telemetry_destinations/$DESTINATION_ID \
    -H 'anthropic-version: 2026-10-21' \
    -H "Authorization: Bearer $(gcloud auth application-default print-access-token)"
```

The bearer token comes from `gcloud auth application-default print-access-token`. She sets `ANTHROPIC_GOOGLE_CLOUD_PROJECT` to her project and `DESTINATION_ID` to the destination's `tdst_...` ID.